**"No file is found with the provided id." Can I mark the file as deleted?**

Not yet. That 404 body is what the Compliance API returns for `claude_proj_file_...` IDs, and it can appear while the file still exists. Each save gives the file a new ID, so an ID captured before the most recent save usually fails with this message.

List the project's attachments to find the file's current ID:

```text
GET /v1/compliance/apps/projects/{project_id}/attachments
```

Then resend your request with the ID from that list. The same body also covers a file that really was deleted, or one that does not exist in an organization your key can read, so the error message alone cannot tell you which case applies.